**The "Code in Claude Desktop" switch in Claude for Government**

**Code in Claude Desktop** is the Claude for Government switch that turns on Claude Code inside Claude Desktop's **Code** tab. Those sessions sign in through Claude Desktop, and the separate **Claude Code** switch does not turn them on. On a device that also carries Claude Code managed settings for Claude for Government, the `env` block, which holds environment variables, still applies to Code tab sessions.